# Design note: where access boundaries fall with Claude's Microsoft 365 connector

An administrator planning a rollout of the Microsoft 365 connector should know which boundaries come from Microsoft 365 and which need a decision.

**Boundary one: the person's own account.** Every user connects their own work or school account, and Claude acts as that user. Two colleagues may therefore reach different content through Claude, since each is held to what their Microsoft 365 account can already reach or change. A team member with access to a project's SharePoint site can have Claude summarize its documents, while Claude can't reach that site for a colleague whose account lacks access.

**Boundary two: SharePoint scope.** The connector offers no way to restrict itself to chosen sites. Claude searches SharePoint across the tenant, which is the organization in Microsoft Entra, using the connected person's permissions. A plan that depends on exposing only a handful of sites through the connector's setup won't work.

**Boundary three: who may connect.** A Microsoft Entra Global Administrator approves the connector once, and that approval attaches to the Microsoft tenant, reaching beyond your Claude organization. Afterward, any person in the tenant who has the connector in Claude can connect a work account, on any Claude plan. An organization that wants a narrower group has to limit who can connect.

**Boundary four: changing content.** The approval can cover permissions that let Claude modify content. Plan to choose what Claude can do at the moment approval is granted. On Team and Enterprise plans, an Owner or Primary Owner limits the connector's tools in Claude.